# Welcome memo: Claude's GitHub access from Slack

To the engineer joining the developer tools group:

Our teams ask Claude about their code in Slack, and you will help maintain the settings that make this possible. The object to learn is the Claude Tag Bundle. A Bundle can grant Claude access to GitHub repositories, and that access follows the Bundle to every place in Slack where it is attached. We manage each Bundle's repositories from our own systems so that Claude can work with each team's code there.

The endpoints that read and replace those repositories belong to the Claude Tag API. It is in beta, its beta header is `experimental-claude-tag-2026-10-21`, and it is open to Claude Enterprise organizations only.

When a request arrives, sort it first. If someone wants a single change made once, edit the Bundle in claude.ai. Reach for the API in three situations:

- A pipeline grants or removes a team's repositories.
- The list of repositories that Claude can use from Slack is kept under version control.
- Claude should read a repository but not write to it.

For API work you need an Enterprise Admin API key, placed in the `ANTHROPIC_API_KEY` environment variable, along with the general Claude Tag API prerequisites. Scopes determine what the key can do. A reporting job that only looks at a Bundle's lists needs `read:claude_tag`. A job that changes the lists needs `write:claude_tag`. Our sync script reads the lists and then updates them, so its key carries both scopes.